**Which tau2-bench extras the smoke test can do without**

Four optional extras of tau2-bench, namely `voice`, `knowledge`, `gym` and `experiments`, are unnecessary for the one-task smoke test in Anthropic's "Picking the Right Model" workshop. An attendee who has to drop one of them from `pyproject.toml` to get past a dependency failure can still verify the wiring. As `TAU_BENCH_SETUP.md` states, only the base install is needed for that test, which runs on the `airline` domain.